**Q: I assumed that setting `betas` on the `anthropic_beta_bedrock_agents` data source replaces whatever beta header it normally sends, so I was going to list `managed-agents-2026-04-01` myself. Do I have to?**

No, `betas` adds to the header rather than replacing it. The `anthropic_beta_bedrock_agents` data source, part of the public-beta Anthropic Terraform provider, always sends `managed-agents-2026-04-01` in the `anthropic-beta` header, whether or not you set `betas`.

The argument is an optional list of strings. Whatever you put in it is sent in addition to two things: `managed-agents-2026-04-01` and the values in the provider's own `betas` setting. Use it only for extra values that this data source should send, and leave it out when you have none.